# Worked example: one pull request against REVIEW.md in anthropic-sdk-python

Suppose a contributor to the anthropics/anthropic-sdk-python repository submits a hand-written helper with tests. A reviewer applying REVIEW.md, the repository's review instructions, finds the following.

**A public class name contains `ApiKey` and `Gitlab`.** Both words are Important findings. In PascalCase and camelCase an initialism takes capitals (`APIKey`, `UserID`) unless it starts a camelCase name, and a product name that isn't an initialism keeps its capitals (`GitLab`). The reviewer first confirms that the name does not override or implement an existing one and is not the same option on another client, since either would excuse it.

**An `async def` refreshes credentials with a direct blocking call.** This is Important. Blocking subprocess, request-signing and credential-refresh calls in an `async def` go inside `asyncify` (from `_utils`) or `anyio.to_thread.run_sync`.

**A private function has a five-line comment.** It is reported, because the limit on a symbol that is not public is three lines. A comment that only restates the code would be reported too.

**A bug is fixed in one of two copies of the same logic, and no test covers it.** That makes two findings: a fix to a single copy, and a behavior change with no test that fails before it and passes after. A hand-written list of fields, variants or names that generated code also carries would add a third, if a missed member would cause a bug and no tripwire test existed.

**A script in `examples/` uses a `*Param(...)` constructor, and the tests lack blank lines between them.** Request params there and in Markdown docs are dict literals. The spacing is reported because `./scripts/format` would change it and CI does not check formatting.